A platform engineer wants to ship some automatic checks inside a Claude Code plugin. Many of her teammates already have checks of their own, and she needs to know where hers belong and whether they will replace theirs.

Per the hook-development skill in Anthropic's plugin-dev toolkit, plugins define hooks in `hooks/hooks.json`. Each event, such as PreToolUse, Stop, or SessionStart, lists entries that have a `matcher` and a `hooks` array. In a plugin file the events sit inside a required `hooks` wrapper:

```json
{
  "hooks": {
    "Stop": [
      {
        "matcher": "*",
        "hooks": [
          {
            "type": "prompt",
            "prompt": "Verify task completion"
          }
        ]
      }
    ]
  }
}
```

Her teammates keep their setup, because plugin hooks merge with the user's hooks and run in parallel. Since parallel hooks don't see each other's output and their order is non-deterministic, she designs hers to work independently.